An archived agent in Claude Managed Agents stays archived, and the same is true of an archived environment. The step is permanent for both kinds of resource, just as archiving a session has no undo. Its practical effect falls on future work: a new session is not allowed to reference the archived agent or environment. Archive one only when no further sessions will need it.